**Get Bundle Target (Claude Tag, beta Organization API)**

Get Bundle Target returns one Bundle Target, which represents a Claude Tag Bundle's attachment to a Slack channel or a Slack workspace. It is an endpoint of Anthropic's beta Organization API:

```
GET /v1/organizations/claude_tag/bundles/{bundle_id}/targets/{target_id}
```

The call returns 404 when `target_id` is the identifier of a Bundle Target that belongs to another Bundle. It also returns 404 when the Bundle Target was detached.